**`get-rest-api-reference` in ThoughtSpot Spottercode: that targets v2 of the REST API, correct?**

Correct. Within the ThoughtSpot Spottercode plugin, `get-rest-api-reference` is described on the Claude marketplace listing as "Guidance for working with the ThoughtSpot REST API v2". Version 2 is the only version of the API that the listing names, and the plugin's summary line also gives REST API v2 as one of the things you can search, together with the Visual Embed SDK and developer guides. For general ThoughtSpot developer documentation the plugin has a separate item, `get-developer-docs-reference`.